**Worked example: one ZDR company, four routes to a covered model**

A software company uses zero data retention (ZDR) on all four of its routes to Claude and wants to try a covered model. Covered models are Mythos-class models and future models of similar capability that Anthropic designates, and their prompts and outputs are retained for 30 days under a policy effective June 9, 2026.

**Route 1: the Claude API direct from Anthropic.** The company has three ZDR workspaces on Claude Platform, and only the prototyping workspace will call the covered model. An administrator opens Workspace > Manage > Privacy Controls in the developer console and turns on retention for that workspace. The other two keep ZDR.

**Route 2: Claude Code through the Anthropic API.** Claude Code takes its data handling from the workspace it operates in, so developers working in the prototyping workspace can now use the covered model. Several developers sign in directly, and for them the administrator enables retention on the organization's Claude Code workspace.

**Route 3: Claude in Azure Foundry.** Here retention is configured per Azure Subscription. Because the existing subscription has Zero Data Retention configured, the team creates a separate Azure Subscription and uses it for the covered model.

**Route 4: Claude Code through Claude Enterprise with ZDR.** Anthropic is releasing controls in the admin console through which the Primary Owner can change the retention setting directly. The company prefers not to touch its production org yet, so it asks Anthropic for help setting up a separate sandbox org.